# How to Run a Hard-Freeze Exception for the MCP Specification

This procedure is for the primary release manager of a Model Context Protocol (MCP) specification release under SEP-3398, the release-cycle process proposal accepted 2026-10-14. Hard freeze is the final month before release, when only critical security vulnerabilities and release-blocking correctness or interoperability defects may be fixed. Exceptions go through the normal pull request (PR) workflow.

1. **Make the case.** Confirm that the change meets those emergency criteria. Write down the qualifying defect, the reason it cannot wait, the smallest correction proposed, and what it does to SDKs and release artifacts.
2. **Open the vote.** Put the corrective PR to a recorded vote of the full Core Maintainer group. You do not need a separate SEP, a SEP sponsor, or a presentation at a meeting.
3. **Set the deadline.** An emergency vote can be held and concluded outside the Core Maintainer review window. You may shorten the usual seven-day period when needed, provided every eligible Core Maintainer is told the deadline and the reason. The threshold does not drop: more than half of all eligible Core Maintainers must vote in favor.
4. **Validate.** Get review from the affected implementation maintainers and run the relevant regression and conformance checks. If observable protocol behavior changes, update the applicable conformance coverage. Do not merge until both approval and validation are complete.
5. **Record and notify.** Log the vote, the decision, the validation results, and any implementation guidance that changed. Tell affected SDK maintainers, then update the SDK readiness summary and the release notes.

Security fixes carry one more rule. Sensitive details follow MCP's existing security reporting and disclosure process, so during an embargo the decision and validation record belongs in the restricted channel. Publish it once disclosure permits.